**Troubleshooting: an expected event is missing from the Compliance API Activity Feed**

*Symptom:* a call to `GET https://api.anthropic.com/v1/compliance/activities` succeeds, but an activity you expected is absent. Check these causes in turn.

**The event is very recent.** Allow up to 1 minute after an activity occurs before it can be queried. If the missing item is a `ccr_session_deleted` activity or a Security posture activity, the delay may be longer, so query again later.

**The event is too old.** Retention lasts 6 years. Separately, the feed has no record of ordinary activity from before your organization first enabled the Compliance API, because there is no backfill. Seeing a few older entries does not contradict this: Access Transparency events are captured for enrolled organizations even when the Compliance API is off.

**An organization filter excluded it.** Requests that include `organization_ids[]` do not return activities belonging to an account. When the goal is an organization's sign-ins and sign-outs, use a key that is restricted to that organization.

**Another filter is too narrow.** Review `activity_types[]` and `actor_ids[]`, each of which must be repeated once for every value. With hundreds of activity types in the feed, the event may have a type you did not list. Check the bounds in `created_at.gte`, `created_at.gt`, `created_at.lte`, and `created_at.lt` too.

**Paging ended early.** A client that quits on seeing a short page can miss data, because a response may contain fewer than `limit` activities while `has_more` is still `true`. Keep sending the response's `last_id` as `after_id` to fetch older pages until `has_more` is `false`.